**Metaview in the Claude Marketplace**

Metaview is a recruiting product with a plugin listing in the Claude marketplace on claude.com, where an "Add to Claude" link accompanies its description. Its one-line self-description reads "The AI platform for recruiting."

The listing presents the plugin as a way to bring Metaview's hiring intelligence into Claude. It describes several kinds of work. Some concern information a team already holds: users can search their recruiting data, analyze it and extract insights from it, and they can query conversations. Others concern prospective hires: users can source candidates and start outreach.

Metaview also has AI agents of its own, and the listing places Claude next to them. In the listing's words, a user can "Use Claude alongside Metaview's AI agents to turn every conversation and signal into faster, better hiring decisions." That sentence is the listing's own claim about the outcome.

Below the description, the listing names the plugin's tools, 16 in total. Five examples are `get_user_context`, `search_conversations`, `group_conversations`, `get_chart_data` and `get_enrichment_status`. Two of those five, `search_conversations` and `group_conversations`, carry the word "conversations", which is the same term that the description uses when it says users can query conversations. The listing gives each tool by name only.